The preview on the tenant-level Config page in the Claude for Government admin portal shows a tenant administrator how a change to a setting would affect each organization in the tenant. It is one of three tasks that the page supports, alongside setting tenant-wide defaults for product behavior and locking settings so organizations can't change them. The page opens from **Settings > Config** in the portal's tenant view.